**Matching organization and workspace IDs in an AWS KMS policy**

The organization and the workspaces are checked with different operators when a Claude Platform customer-managed encryption key (CMEK) in AWS KMS is restricted by workspace. Workspace compartment IDs go in an array under `kms:EncryptionContext:anthropic:compartment_uuid`, where the operator is `StringEqualsIfExists`:

```json
"StringEqualsIfExists": {
  "kms:EncryptionContext:anthropic:compartment_uuid": ["<COMPARTMENT_UUID>"]
}
```

The Anthropic organization ID also sits in an array, under `kms:EncryptionContext:anthropic:org_uuid`, but it uses plain `StringEquals`:

```json
"StringEquals": {
  "kms:EncryptionContext:anthropic:org_uuid": ["<ORGANIZATION_UUID>"]
}
```